**Q: We run Claude Managed Agents sessions in our own self-hosted sandbox. I assumed memory stores weren't an option there. True? If not, do I write the syncing myself?**

That assumption is outdated. Since August 19, 2026, Claude Managed Agents sessions that run in a self-hosted sandbox can attach memory stores.

If you use the worker from the Python, TypeScript, or Go SDK, it handles the transfer in both directions. The worker downloads each attached store into the sandbox at that store's `mount_path`, the location where its contents appear. It also syncs the agent's changes back to the store. With several stores attached, each one is downloaded to its own `mount_path`. Those three languages are the ones whose SDK workers gained this download-and-sync behavior in that release.